**Routine (Claude Tag)**

A routine is Claude Tag's name for standing work, meaning a job that runs on a schedule. Watching a channel, following a pull request, and posting status updates are all examples of routines. You can hand Claude a routine from any Slack channel that Claude is in, by mentioning `@Claude` and describing the work in a message.